For the sake of consistency, Aisha's API team rewrites every upstream failure into a house style with its own wrapper and message. She plans to do the same for the proxy that carries Claude Code requests to the model provider.

An LLM gateway for Claude Code, which is what that proxy is, must return upstream errors unmodified. Claude Code's automatic recovery matches on the wording of an error, so wrapping errors in the gateway's own envelope breaks that recovery.

One exception exists. An envelope is acceptable when its message carries one of the `capability_rejected:` tokens that a Claude apps gateway substitutes for cloud providers' error wording. Aisha's house wrapper carries no such token, so she disables it for Claude Code traffic and passes the provider's errors back exactly as they arrive.